**In the Zoom plugin's sample webhook handler, what status codes go back to the sender for good and bad requests?**

The Express.js quick-start handler in the `setup-zoom-webhooks` skill (Zoom plugin, anthropics/knowledge-work-plugins) listens on `POST /webhook` and has two outcomes. When the `x-zm-signature` header, held in `signature`, does not match the computed `hash`, it returns HTTP 401 with the text "Invalid signature":

```javascript
if (signature !== `v0=${hash}`) {
  return res.status(401).send('Invalid signature');
}
```

A request that passes the check has its `event` and `payload` fields read from the JSON body. The handler logs the event name and answers with HTTP 200:

```javascript
const { event, payload } = req.body;
console.log(`Received: ${event}`);

res.status(200).send();
```